**The project owner has a thread hooked up to her computer, and now the Compliance API gives me 409 when I delete the project. Did part of it get removed?**

Nothing was removed. For a claude.ai project in the new projects experience, Delete project returns 409 Conflict and deletes nothing when the project has a session that blocks the delete. The session of a thread connected to the owner's computer is one example of a blocking session, so it is a plausible cause here.

It isn't the only possibility: a project with more than 5,000 sessions can be refused the same way. This differs from a 429 or a 503 with no error code, which can come after some sessions are deleted. The endpoint is for Claude Enterprise organizations only.